A newly hired data engineer has cloned his team's pipeline repository and wants the review plugin that his colleagues use to work there too. He does not know what he will be asked or which rules will apply to his code.

In Verity by Codacy, a plugin listed in the Claude marketplace, the `init` component sets Verity up in a project. It asks the setup questions in the session itself, signs in, and runs the install. The questions cover two things: sign-in and the Standard. For the Standard there are two choices, which are to use the team's Standard or to write project rules from a repo profile. Since his colleagues already use Verity, the engineer can choose the team's Standard if they have one; otherwise he can choose to write project rules from a repo profile.